**I've got 240,000 short classification requests for Claude. Can they all go into one Message Batches API submission? They're tiny, so size shouldn't matter.**

No. A single batch in the Claude Message Batches API (`POST /v1/messages/batches`) holds up to 100,000 requests or 256 MB, and small requests don't lift the count limit. Your 240,000 requests need at least three batches, for example 100,000, 100,000 and 40,000. The size limit works independently in the other direction: a batch with far fewer than 100,000 requests still has to stay within 256 MB. When you write the code that splits the work, track both the request count and the total size, and start a new batch before either one passes its limit.